**Q: How do I ask a busy Claude agent for a status line without making it think it should stop and wait for me?**

**A:** Put both requests in the same sentence: report briefly, then keep going. Anthropic's Python example for quiet agents uses this text, delivered as a turn-scoped system message, which is a beta Claude API instruction (`mid-conversation-system-clear-at-2026-08-21`) that applies until the next user message:

```python
REMINDER = (
    "The user hasn't heard from you in a while: "
    "say in a few words what you're doing, then continue."
)

messages.append(
    {
        "role": "system",
        "content": REMINDER,
        "clear_at": "next_user_message",
    }
)
```

The opening clause gives the reason, "in a few words" asks for something short, and "then continue" tells Claude to resume the task. The example sends it after five silent steps, no more than three times while the agent stays quiet.